Ruby gems come from `rubygems.org` and `index.rubygems.org`, PHP packages from `packagist.org` and `repo.packagist.org`, and Python packages from `pypi.org` and `files.pythonhosted.org`. Rust uses `crates.io`, `index.crates.io`, `static.crates.io` and `static.rust-lang.org`, while Node.js uses `registry.npmjs.org`, `registry.yarnpkg.com` and `nodejs.org`. Go's `proxy.golang.org` and `sum.golang.org` accept only some `GET` and `HEAD` requests. A `limited` Claude Managed Agents (beta) cloud sandbox reaches all of these once `allow_package_managers` is `true`. The set is subject to change by Anthropic. If untrusted input carries a prompt injection that works, an allowed host can serve as a route for files to leave.